**Q: Are zero data retention and HIPAA support on by default for Claude in Microsoft Foundry?**

No. Both are arrangements that you request, and each has conditions.

**Legacy zero data retention (Legacy ZDR)** is open to eligible customers, on request, and Anthropic must approve it.

**HIPAA readiness** is the arrangement for organizations that handle protected health information (PHI). Claude in Microsoft Foundry counts as an eligible service provided that you meet the requirements.

Model choice adds a caveat: Covered Models, including Claude Opus 5.6, require 30-day data retention unless you qualify to use them with zero data retention. The page "Data handling on Claude in Microsoft Foundry" gives the requirements and says whom to ask. Anyone with retention or HIPAA requirements should read it before sending data.